A request to "remove" part of a contracts practice profile does not lead to deletion in Anthropic's Commercial Counsel plugin. Instead the value is to be replaced with the marker `[Not configured]`, and the user is to be told how the plugin will behave with that item unset. This rule against deleting any section of the profile is one of the guardrails that the `/commercial-legal:customize` skill in the claude-for-legal repository sets for Claude.